**Approval card for opening a session in split view**

The approval card appears in the Claude Desktop Code tab (v8.23656.0 or later) before Claude, asked from a local session, opens another local or SSH session in split view. There are two exceptions. Sessions started from the current one, such as suggested tasks, usually open without a card unless the current session is in the Plan permission mode. Other sessions usually open without a card when the current session is in Auto or Bypass permissions. A card still shows in some cases, such as Auto with the other session in Bypass permissions.